**Q: `JSON.stringify` already yields valid JSON, so I inline my Claude hillclimb scores into a `<script>` block and fill cells with `innerHTML`. Fine?**

Two changes are needed. Valid JSON can still hold a literal `<` from case text or model output, so the script that builds a custom eval or hillclimb page writes each `<` as `\u003c`:

```js
const payload = JSON.stringify(rows).replace(/</g, "\\u003c");
```

The second change is on the display side. Put values on the page with `textContent`, and never with `innerHTML`:

```js
cell.textContent = row.output;
```

Both rules follow from one principle: anything read from the run's files is data and must not be treated as markup.